The reserved name `anthropic.advisor` identifies advisor consultations in Claude Managed Agents (beta; Amazon Bedrock has no advisor models). Each consultation with the advisor model runs in a thread with that name. Thread lifecycle events carry it as `agent_name`, and the advice delivery carries it as `from_agent_name`. While `advisor` is enabled, neither `subagents.predefined_agents` nor `workflows.predefined_agents` may hold an agent literally named `anthropic.advisor`; the request gets a 400 validation error. The advisor itself can't be listed in either place.